**Q: Phone and SMS providers for Zapier for Sales?**

Four are named for calls and texts: Quo, Twilio, RingCentral and Aircall. According to its listing on the Claude marketplace, the Zapier for Sales plugin works through Zapier with those four services for calls and texts. The descriptions of its individual components show where they come up. Quo, Twilio and RingCentral appear in new-lead-follow-up, which texts or emails new leads within minutes. Aircall appears in call-logging, which pulls call notes and transcripts and logs summaries to the CRM as notes or tasks.